Before approving study time for her support team, a customer service manager wants to know what people will be able to do once they finish a course on writing instructions for Claude.

Anthropic's Prompt Engineering Interactive Tutorial, part of the anthropics/courses GitHub repository, states four learning goals. After completing the course, Anthropic says, a learner will be able to:

- Master the basic structure of a good prompt
- Recognize common failure modes and learn the '80/20' techniques to address them
- Understand Claude's strengths and weaknesses
- Build strong prompts from scratch for common use cases

The manager can copy these four goals into her training plan. The first and last concern writing prompts, the second concerns spotting and addressing the usual ways prompts fail, and the third concerns knowing what Claude does well and badly.